**No new parameter to learn for subagent previews**

Code that already requests incremental text from the session-level stream of Claude Managed Agents (beta) can ask a subagent's thread for the same thing. A thread is one agent's isolated event stream, and its endpoint accepts the identical query parameter, `event_deltas[]`:

```
GET /v1/sessions/{sid}/threads/{tid}/stream?event_deltas%5B%5D=agent.message
```

Three points apply when consuming it. Previews cover only plain assistant text. Fragments are gathered in one accumulator per connection. The read loop ends at the `session.thread_status_idle` event.